# Worked example: counting birds in a drawing with the Claude API in Python

The file `vision-example.jpg` is a drawing of a sunset over mountains and water, with three small birds in the sky. The goal is to ask Claude how many birds it shows.

On the Claude API, an image block (or a document block, for a PDF) needs a `source` field that says where the file comes from. Three kinds exist: `"base64"` for the file written as text inside the request, `"url"` for a public address, and `"file"` for an ID that the Files API returned after an earlier upload. This example tries the first two.

**The drawing is only on disk.** With no public URL, the API has nowhere to fetch it from, so the image goes inside the request. Requests are JSON, which is text, and base64 is a way to write any file as text:

```python
import base64

with open("vision-example.jpg", "rb") as f:
    image_data = base64.standard_b64encode(f.read()).decode("utf-8")

content = [
    {
        "type": "image",
        "source": {
            "type": "base64",
            "media_type": "image/jpeg",
            "data": image_data,
        },
    },
    {"type": "text", "text": "How many birds are in this picture?"},
]
```

Here `media_type` states the image's format and `data` holds the encoded text. Sent in a message, this content gets the reply: "There are 3 birds in the picture, flying in the upper-left part of the sky."

**The drawing is already online.** Only `source` changes, and the API fetches the image itself:

```python
{
    "type": "image",
    "source": {
        "type": "url",
        "url": "https://platform.claude.com/docs/images/vision-example.jpg",
    },
}
```

That address has to begin with `https://`. Anything else makes the API return a 400 error.